`JsonValue`, `HashSet`, `Map` and `Optional` are the four imports in the Java reconnect-and-tail pattern for Claude Managed Agents session events (beta). One comes from the Anthropic Java SDK's `com.anthropic.core` package, and three come from `java.util`.

```java
import com.anthropic.core.JsonValue;
import java.util.HashSet;
import java.util.Map;
import java.util.Optional;
```

`HashSet` stores the ids of events already seen. The other three form the type `Optional<Map<String, JsonValue>>`, which `event._json().orElseThrow().asObject()` returns when the code reads an event's raw JSON to find its `id`.